**So I've handed my agent a Subtext link. Walk me through what happens next, because I'd like to know what's left for me to do.**

According to the Claude marketplace listing for Subtext, a session replay tool built for agents, the agent first jumps to the right moment in the recorded session. There it inspects screenshots and accessibility trees, diffs the DOM state (compares the page's structure at different points), and reads console and network activity, all with the aim of finding the root cause. It then does one of two things: it files the fix, or it hands you the finding. Your job is to check the result. In the listing's words, "You review the answer, not the replay."